Event handling should be set up before a Flutter app enters a Zoom Video SDK session, according to the workflow recommended by the partner-built Zoom plugin in Anthropic's knowledge-work-plugins repository on GitHub. Once `initSdk(initConfig)` has initialized the SDK, and ahead of the `joinSession(joinConfig)` call, the app registers its app state handlers together with one or more event listeners. The listener that the workflow names is `ZoomVideoSdkEventListener`.